**Briefing: results reported by five Anthropic marketing teams using Claude**

On January 26, 2026, Anthropic published an article in its "How Anthropic uses Claude" series. Most of it follows growth marketer Austin Lau, who used Claude Code to build a Figma plugin and a Google Ads copy workflow. It also notes that he was not the only marketer at the company building with Claude, and it lists results from five other teams in the marketing organization. All figures below are Anthropic's own.

| Team | What it did | Reported result |
|---|---|---|
| Influencer Marketing | Used Claude to write scripts for influencers and podcasts | 100+ hours per month freed for higher-value work |
| Customer Marketing | Drafted case studies in 30 minutes instead of 2.5 hours | 10 hours saved per week |
| Digital Marketing | Built web development workflows | Team productivity up 5x year-over-year |
| Product Marketing | Used Skills and Projects to create launch briefs | 5-10 hours saved per launch |
| Partner Marketing | Built self-serve event enablement for Sales | 40% less time spent on trade show prep |

The five results are measured in different units. Influencer Marketing's figure is monthly, Customer Marketing's is weekly, and Product Marketing's is counted per launch. Digital Marketing's is a year-over-year multiple of productivity, while Partner Marketing's is a percentage cut in one kind of work, the preparation for trade shows.

Anthropic's argument in the article was that an opportunity is developing for teams that adopt tools like Claude Code: they can spend less time on repetitive execution and more time on the things that matter to their job.